An animation studio's script-feedback tool runs on one Google Kubernetes Engine (GKE) cluster, while experiments run on others. The developer has a hand-written check in the app that refuses to start elsewhere, and she would prefer that Claude API access itself depend on where a pod runs.

A Workload Identity Federation (WIF) federation rule can do that through its `condition` matcher, a Common Expression Language (CEL) expression over the token's claims. With GKE Workload Identity in place, a token requested with `format=full` also includes three claims:

- `google.compute_engine.project_id`
- `google.compute_engine.zone`
- `google.compute_engine.instance_name`

Referencing them in the condition scopes access to a specific cluster or node pool. This expression tests the project:

```text
claims.google.compute_engine.project_id == "my-project"
```

Her pods add `format=full` to the metadata server request so that the claims are present, and the rule matches on `sub` and `email` as well.